To trim overhead, a courier company's developer collects five address lookups from the agent before answering any of them. Some sessions stall with three lookups queued and no fourth arriving.

The routing agent uses async tools in Claude Managed Agents (beta, header `managed-agents-2026-04-01`), the feature that lets an agent keep working while tool calls run. In these sessions the server can hold back a call until the client answers other calls. A client that waits for a full batch may be waiting for a call that the server won't release yet.

The client should answer each call without waiting for more, sending `user.custom_tool_result` as each lookup completes. It also has to handle every custom tool that the agent has, including rarely used ones, and every call that can need confirmation, which it answers with `user.tool_confirmation`.